**Headers `anthropic-version` and `x-api-key` on Get project document content**

`anthropic-version` and `x-api-key` are the two headers listed for the Claude API's Compliance API endpoint `GET /v1/compliance/apps/projects/documents/{document_id}`, which retrieves one project document. Both take string values. They differ in one respect: `x-api-key` is marked as an optional string, while `anthropic-version` is a string with no optional marking.